**Hostnames sent to `api.anthropic.com` during Code sessions**

Each time Claude Code is about to fetch a web page in a Code session of Claude Desktop on third-party (3P), the hostname of that page goes to `api.anthropic.com` first. This default behavior is called the Web Fetch domain check. An administrator who wants to end the connection can list `WebFetch` in the managed-configuration key `disabledBuiltinTools`, or can use `skipWebFetchPreflight` with the value `true`.